**Timeline: the sample thread INC-2014 (fictional)**

The sequence below comes from `test-fixtures/corpus/threads/INC-2014.md` in anthropics/oncall-kit, Anthropic's GitHub repository for an on-call kit that places Claude in an incident channel. The thread is labeled "FICTIONAL — test fixture". It was written as sample data and documents no actual incident, so every name and event here is part of the fixture.

- **2026-05-16, 22:40.** The account alerts-bot posts that the alert `mq-stall` is firing.
- **First report.** Dan Kovac says the queue has been frozen for 25 minutes. A single PR (pull request) is retrying a semantic conflict in a loop, and the coordinator keeps putting it back in the queue.
- **Ownership question.** Kovac points out a mismatch between the written record and practice: CODEOWNERS lists @build-tools for `/merge-queue/`, but in his words @infra-runtime "always ends up fixing these." He asks whether Priya is around.
- **Proposed fix.** Priya Shah answers: "evict the PR, then cap retries at 3 — patch incoming."
- **At +52m.** Kovac closes the thread with "evicted, queue draining, retry cap merged."

For context, the On-Call Kit is the kit behind an Anthropic blog post on building a CI on-call with Claude. It supplies playbooks, templates and a guided setup that drafts playbooks from a team's own incident history, reading past incidents such as alert threads. INC-2014 has the form of an alert thread, but it sits in the repository's `test-fixtures` directory as made-up material, and it is not a record from any team's history. The kit itself is marked as a reference implementation, not maintained and not accepting contributions.